**A Bash command stopped mid-run by an output-file check**

If a Bash command in Claude Code is still executing when its output path fails verification, the command does not get to finish. Verification here means confirming that the file under Claude Code's temp directory is the one it created and that no symbolic link, additional hard link, or relocated directory redirects the path. On a failure during the run, Claude Code halts the command, and the result reads:

```text
Command killed: its output file was replaced or could no longer be verified
```